Editors at a small travel magazine use an in-house chatbot to draft itineraries. Sometimes a long answer ends mid-sentence, and nobody can tell whether it was finished. Marcus, who maintains the bot, had been guessing from the final punctuation.

The Messages API states it directly: when a response's `stop_reason` is `max_tokens`, Claude's reply was cut off. The TypeScript client in the Model Context Protocol (MCP) tutorial "Build an MCP client" (docs version 2026-07-28) does three things in that case. It shows the partial reply, it tells the user that the reply is incomplete, and it leaves the reply out of the conversation history.

```typescript
for (const block of response.content) {
  if (block.type === "text") finalText.push(block.text);
}

if (response.stop_reason === "max_tokens") {
  finalText.push("[Reply cut off at the max_tokens limit]");
  break;
}
```

The `break` comes before any push to `this.messages`, so the truncated text is never stored.